**I thought `display: "updates"` was all it took for Claude progress updates. A reviewer says my request is incomplete. What's missing?**

Most likely the beta flag. Progress updates, the notes that Claude writes between tool calls, are in beta on select models, so a Messages API request needs two things: `thinking.display` set to `"updates"`, and the beta header `thinking-display-updates-2026-08-18`, sent with each request. In the Python SDK, the beta goes in `betas`. This example uses Claude Opus 5.5, with your own `tools` and `messages`:

```python
response = client.beta.messages.create(
    model="claude-opus-5-5",
    max_tokens=16000,
    thinking={"type": "adaptive", "display": "updates"},
    betas=["thinking-display-updates-2026-08-18"],
    tools=tools,
    messages=messages,
)
```

Amazon Bedrock (bedrock-runtime) takes the beta in a different place: the `anthropic_beta` array of the request body.

```json
"anthropic_beta": ["thinking-display-updates-2026-08-18"]
```